**Q: An owner denied a connector last week in claude.ai. Now the API lists it as `pending` again. I thought denied was final?**

A denial isn't final. In the Connectors API (beta, Claude Enterprise only), a Connector Request gathers members' requests for one directory connector, and its `status` is `pending` whenever any member is waiting for a decision. If a member asks again after a decision, the same Connector Request returns to `pending`. A second record is not created.

When nobody is waiting, `status` reports the most recent decision, either `approved` or `denied`. That decision can be made through the Connectors API or by an owner in claude.ai, and `GET /v1/organizations/connector_requests` reflects both. In your case, a new request from a member after the denial would explain the change.